**Okay, I'm signed in to the Zoom Marketplace and I've got my app set up, but I'm a bit lost. Where's the SDK file, and is there one for Linux?**

Look in your app's **Download** section, and yes, Linux is among the platforms. The Zoom plugin, a partner-built Claude plugin in Anthropic's knowledge-work-plugins repository, gives three steps in its reference for the Zoom App Marketplace:

1. Go to your app's **Download** section.
2. Select the platform: iOS, Android, Windows, macOS or Linux.
3. Download the SDK package.

The same reference says that Zoom's Meeting SDK and Video SDK must be obtained this way, after signing in, since they are not on public package managers, apart from the Web SDKs on npm.